The app-store age verification requirement comes from new laws in certain US states, and its rollout is happening in stages across different states rather than all at once. It obliges app stores to verify users' ages and share that information with app developers. Claude relies on this information to enforce its minimum age of 18 for creating and using a Claude account.